# Test-driven example: is this Claude API model string pinned?

A Python lint rule should warn when a config file names a Claude API alias instead of a pinned model ID. It handles Claude 4.5 and later names, and the tests come first.

```python
assert kind("claude-haiku-4-5-20251001") == "dated"
assert kind("claude-haiku-4-5") == "alias"
assert kind("claude-opus-4-8") == "dateless"
assert kind("claude-opus-5") == "dateless"
```

**Test 1.** An eight-digit `YYYYMMDD` date after the minor version marks the format `claude-{name}-{major}-{minor}-{YYYYMMDD}`, which only pre-4.6 models use.

**Test 2.** `claude-haiku-4-5` is a convenience alias. The Claude API offers such short names for the Claude 4.5 models, each pointing at the latest dated snapshot of its minor version. Aliases are excluded from the guarantee that an ID's underlying model stays constant, so this is the case to warn on.

**Test 3.** `claude-opus-4-8` has no date either, yet it is the canonical ID of its release and names one fixed snapshot. A rule that flags every undated string would be wrong here.

**Test 4.** The format `claude-{name}-{major}[-{minor}]`, introduced with the 4.6 generation, omits the minor segment for major-version releases, so the parser must accept a single number.

```python
def kind(model: str) -> str:
    parts = model.split("-")[2:]      # drop "claude" and the name
    if len(parts[-1]) == 8:
        return "dated"
    major = int(parts[0])
    minor = int(parts[1]) if len(parts) > 1 else 0
    return "dateless" if (major, minor) >= (4, 6) else "alias"
```

Tests 2 and 3 have the same shape, so only the version number separates them: at 4.6 or above, an undated string is the snapshot itself.